On Monday morning, Kofi opens the support inbox of a running shoe store and finds forty unanswered messages. The answers to most of them already exist in the help material his team wrote, but finding each one and rereading the earlier thread takes time.

The WooCommerce Customer Support by Chatway plugin for Claude includes a skill for this, `chatway-ai-reply-assistant`. It drafts and sends customer replies using two inputs: the conversation history and the user's Chatway knowledge base. The history supplies what has already been said, and the knowledge base supplies the team's own answers.

The skill is meant for requests to answer live chat conversations or support tickets and to prepare reply drafts. Because it can both draft and send, Kofi can ask Claude for drafts when he wants to read the replies first.